Gareth edits a trade newsletter and wants Claude Cowork to profile his writing style. He has no working folder prepared and is unsure whether he needs one. His colleague Bea has the opposite question: she would rather not connect her mail and asks if that rules her out.

Both can use "Write in my voice," the Claude Cowork workflow that saves a writing profile as a skill named /my-voice. It runs almost entirely through connectors, which let Claude work directly with a person's tools, so the working folder is optional for Gareth.

Bea can export a folder of writing samples, such as sent emails and docs she is proud of, and point Claude at that instead, for example Personal / Writing-Samples in Cowork's chat bar. Either way, each should create a project so the profile and later corrections stay attached.